The Message Batches API, reached at `/v1/messages/batches`, is not HIPAA eligible. This API is the Claude Platform feature that accepts large volumes of Messages requests and processes them asynchronously. Its data handling status reads "Not eligible" for HIPAA, and it reads the same for zero data retention.